`/^[A-Za-z0-9_-]+$/` is the regular expression used in the format test of the Zoom plugin's PKCE guide. It accepts a string made only of letters, digits, underscores and hyphens. The test applies it to both values in PKCE (Proof Key for Code Exchange), the code_verifier and the code_challenge, and expects `true` each time. The Zoom plugin is a partner-built plugin in Anthropic's knowledge-work-plugins repository.

```javascript
const { code_verifier, code_challenge } = generatePKCE();

console.log('Verifier chars:', /^[A-Za-z0-9_-]+$/.test(code_verifier)); // true
console.log('Challenge chars:', /^[A-Za-z0-9_-]+$/.test(code_challenge)); // true
```